Unstructured Foundation is a plugin listed in the Claude marketplace on claude.com. Its listing describes two jobs: connecting sources and searching processed documents. A user works with the plugin to connect the sources that documents come from, and then to search the documents once they have been processed. The marketplace page for the plugin is at claude.com/marketplace/plugins/unstructured-foundation.